**Q: Checking my understanding: by default the Claude Tag channel data source shows only what's saved on the channel, and I need a flag to get the effective values?**

That's right. In the Anthropic Terraform provider's `anthropic_beta_claude_tag_slack_channel` data source, the flag is the Boolean `include_inherited`. When it is `false` or left out, `settings` holds what the Slack channel itself stores.

Set it to `true` and `settings` holds what applies in the channel once the settings levels above it are taken into account. In that case every member of the `sources` attribute names the level that a value comes from.

```hcl
data "anthropic_beta_claude_tag_slack_channel" "effective" {
  id                = var.channel_id
  include_inherited = true
}
```

`var.channel_id` stands for the channel's `slch_` identifier.